Commands in the Claude Code Discord plugin such as `/discord:access allow` and `/discord:access group add` take numeric snowflake IDs, which have to be copied out of Discord. For a channel, right-click it and pick Copy Channel ID. For another member, right-click them and pick Copy User ID; for yourself, right-click your avatar in the lower-left. First turn on the setting these steps rely on, at User Settings → Advanced → Developer Mode.